# The Event Sequence of a Budget Pause, for Dashboard Builders

A dashboard that follows a Claude Managed Agents session reads Server-Sent Events from `GET /v1/sessions/{id}/events/stream`. When the session has a budget, meaning a cap on list cost, the dashboard can show the pause accurately if it knows where the pause starts and in what order the events come.

The pause starts at a gate in front of the model. Each time a thread is about to make a model request, the platform checks whether consumed list cost has reached the cap, and it pauses that thread if so. The stream then reports the pause in this order:

```text
1. session.thread_status_idle   one per thread, as each pauses
2. session.usage                cumulative usage and tracked list cost
3. session.status_idle          stop_reason: budget_reached
```

The thread events normally carry `stop_reason: budget_reached`. One case differs: a thread whose closing request both crossed the cap and completed its turn shows `end_turn`. A dashboard that colors its banner from thread events would miss the pause in that case, so the banner should follow the session-level `stop_reason`.

The last two events form a fixed pair. `session.usage` always comes immediately before the `budget_reached` idle, so the cost figure is already in hand when the banner changes. Child threads' own streams do not carry `session.usage`; it appears on the session stream and in the events list.

Sessions that use dynamic workflows add a per-run signal. Every run that the budget pauses gets `workflow_run.status_idle`, and the same run gets `workflow_run.status_running` when it resumes. A row for each run can switch between "paused" and "running" on those two events.